Testing a Claude prompt calls for inputs that resemble what the prompt will face once it is in production. A developer gathers sample questions or requests of the kinds the prompt will handle, and each one later gets inserted into the placeholder of the prompt template to form a full prompt. This collection is called the eval dataset, and building it is the second of the five steps in a prompt evaluation workflow, coming right after the initial prompt is drafted.